**I've been reading through the Claude API's beta user profiles types and I keep running into `BetaUserProfileAction`. I assumed it describes something my server does when it calls the endpoint. Have I got that right?**

No. In the beta Action URLs reference, `BetaUserProfileAction` describes the action taken by the person who opens the action URL, the link that sends a profile's end customer to the Verification Portal. The type is discriminated by its `type` field, so that field identifies which action is meant. Its definition reads:

```
BetaUserProfileAction = BetaUserProfileEnrollEndUserAction
```

That definition lists a single variant, `BetaUserProfileEnrollEndUserAction`, in which the end-user the profile represents enrolls in a program.